The Early Reachability Audit of the Claude Security plugin for Claude Code works out which code is reachable without regard to configuration. Its stated reason is that the operator, not the attacker, picks the configuration, and deployments in the field run all of them. Every branch gated by a configuration option is therefore treated as takeable. The options that a path needs are written down as metadata about that path and are never used to prune it from the analysis.